Default colors are a last resort in charts made with Anthropic's claude-tag-data-viz plugin, used only when no color can be inferred. Before falling back, Claude is instructed to look in the conversation and in memory for brand guidelines, CSS variables, or a tailwind config. The meaning of the data counts too, with green for success and red or amber for errors. The background of the chart's destination is passed to the chartkit function `theme(bg=...)`, while brand colors go to `palette(base=...)` or straight into the plot. These rules form step two of the plugin's graphing skill.